**`client.messages.create` as a template for all four document Skills**

`client.messages.create` in the Claude Python SDK can keep one shape whether an Agent Skill builds a presentation, spreadsheet, Word document or PDF. The fixed parts are `model="claude-opus-5-6"`, `max_tokens=16000`, a `container` with one `skills` entry, one user message and the code execution tool. Only `skill_id` and the prompt change. Here is the spreadsheet variant, with `client` as the SDK client:

```python
response = client.messages.create(
    model="claude-opus-5-6",
    max_tokens=16000,
    container={
        "skills": [{"type": "anthropic", "skill_id": "xlsx", "version": "latest"}]
    },
    messages=[
        {
            "role": "user",
            "content": "Create a quarterly sales tracking spreadsheet with sample data",
        }
    ],
    tools=[{"type": "code_execution_20260521", "name": "code_execution"}],
)
```